Ines maintains an internal evaluation script that needs to run against two of her company's project areas in the Claude Console. The credential she inherited works in only one of them, and she has been juggling a different credential for each area.

Those areas are Workspaces, spaces that separate API resources by use case, and her inherited credential is a Workspace key. Workspace keys are legacy and work only in the Workspace where they were created.

Personal keys and service account keys behave differently. Each one is scoped either to a single Workspace or to the organization. An organization-scoped key works in several Workspaces, so a personal or service account key with organization scope suits Ines's script. A personal or service account key scoped to one Workspace would leave her with the same restriction she has now.